**Does it matter what sits behind the proxy?**

Ingrid, a platform engineer at a shipping company, knows that her team's proxy forwards requests to AWS. She assumes she has to tell the Office assistant to speak AWS's request format.

Usually she doesn't. For the Claude Office add-in, the setup wizard in Anthropic's claude-for-msft-365-install plugin asks which API the gateway exposes. The answer is almost always Anthropic's `/v1/messages`, which LiteLLM, Portkey and Kong default to.

The manifest key `gateway_api_format` is set only if the gateway is a thin proxy that preserves the upstream wire format:

| Value | Format passed through |
|---|---|
| `bedrock` | `/model/{id}/invoke…` |
| `vertex` | `…:rawPredict` |

In that case `gateway_url` points at the pass-through path, for example `https://litellm.acme.com/bedrock` or a path ending in `/vertex_ai/v1`. If Ingrid's gateway offers a unified `/v1/messages` route, she leaves `gateway_api_format` unset even though Bedrock is behind it.